When a summer festival ends, its ticketing developer plans to tear everything down with Terraform and bring it back next June. The configurations include a skill that teaches the box-office agent the refund rules, refined over many revisions, and a dedicated workspace whose keys a scanner app still uses.

Two destroys in the Anthropic Terraform provider (beta; breaking changes are expected) reach further than that plan assumes. Destroying an `anthropic_skill` deletes every version of the skill, including the earlier revisions. Destroying an `anthropic_workspace` archives the workspace for good and ends its API keys, so the scanner app would lose its key and next June would need a new workspace.

The developer reads the plan before agreeing to `terraform destroy`, and leaves the workspace in place while the scanner app depends on it. What destroying other types does is described on the Terraform Registry.